`counterpoint` is a field of the `print_summary` tool in the April 2024 Claude Cookbook recipe "Extracting structured JSON using Claude and tool use". It appears in the `required` list of the tool's `input_schema`, yet it has no definition under `properties`, which covers only the other five names:

```python
"required": ["author", "topics", "summary", "coherence", "persuasion", "counterpoint"],
```

In the sample run of this Python example, with `claude-haiku-5-5` as the model, the JSON output still included a `counterpoint` string.